**Authentication history: the deny reason for a WIF exchange**

The authentication history page in the Claude Console shows why a Workload Identity Federation (WIF) exchange was denied. Its address is `https://platform.claude.com/keys/workload-identity?tab=history`. The page is needed because the error sent to the workload, a `401` `authentication_error` with the message `Authentication failed`, is opaque and gives no cause. When an Okta token is refused during an exchange for Claude API access, this page is the first thing to check.